Service tiers, a legacy Claude API feature for balancing availability, performance, and predictable costs, are supported on the Messages API. They are not available for Managed Agents. On the Messages API, support covers select models, and using Priority Tier (the tier that prioritizes requests over all others) requires an existing Priority Tier commitment, which Anthropic no longer sells.